A defective DMCA notice is not a proper notice, so triage of an incoming takedown begins by checking whether it satisfies §512(c)(3), the provision setting out a takedown notice's elements, on its face and flagging whatever is absent. Alongside that check go the basic details: who sent it (entity, signer, address and email), which platform notified the recipient, what work is claimed, which URLs or identifiers are accused, and when the takedown or notice happened. Pulling out these details is the opening step of respond mode in the takedown skill of the ip-legal plugin, part of Anthropic's claude-for-legal repository.